**Q: I'm building a little web app where people drop in recordings for Zoom Scribe to transcribe. Some are short clips, some are long. How do I choose between fast and batch?**

Split by size and length. The Zoom plugin's Scribe troubleshooting guide, in the anthropics/knowledge-work-plugins repository, advises fast mode (synchronous transcription) for smaller, interactive files. It advises batch mode, which runs as a job, for large uploads or longer media where waiting synchronously through the web UI is brittle.

Since yours is a hosted UI, the guide has one more recommendation. Wrap fast mode in an async request/polling flow instead of holding the browser open for the entire upstream response. That advice is part of its guardrails against `504 Gateway time-out` errors.